**Code review: token accounting for an Anthropic Python SDK tool runner**

Submitted code, where `tools` is a list of `@beta_tool` functions and `messages` holds the opening user message:

```python
runner = client.beta.messages.tool_runner(
    model="claude-sonnet-4-6",
    max_tokens=4096,
    tools=tools,
    messages=messages,
)
for message in runner:
    pass
print("Input tokens:", message.usage.input_tokens)
```

**Runner setup: approved.** The tool runner is a beta helper reached through `client.beta.messages`, and these four arguments are how to create one without compaction, meaning that the history is never replaced by a summary.

**Loop: approved.** The runner is iterable. Looping over it advances the tool-use cycle, with a single Claude message yielded on each turn.

**Usage report: changes requested.** Each yielded message reports the usage of its own turn. The `print` runs after the loop, so it shows the final turn only and labels that as the run's input. Accumulate inside the loop:

```python
total_input = 0
total_output = 0
for message in runner:
    total_input += message.usage.input_tokens
    total_output += message.usage.output_tokens

print(f"Input tokens: {total_input:,}")
print(f"Output tokens: {total_output:,}")
print(f"Total tokens: {total_input + total_output:,}")
```

**Size of the error.** The Claude Cookbook tutorial on automatic context compaction (November 24, 2025) used running totals like these for an uncompacted run of 5 support tickets on `claude-sonnet-4-6`. That run lasted 37 turns and consumed 208,838 tokens, split into 204,416 of cumulative input and 4,422 of output. Its last turn had 9,475 input tokens. The submitted code would have printed that figure, which is less than a twentieth of the real input total.